A backend developer cleaning out old agent prompts is afraid of deleting too much. Some instructions describe real business behavior, and he needs to know which kind should survive a merge untouched.

The single loop plan in the support-desk example of Anthropic's single-agent-loop-kit repository ("as-tool" run, audited 2026-10-09) names three sets of rules worth carrying over as they are when subagents fold into the main agent. The first is the date format at `shipping.md:6`, which writes dates as "October 3". The second is the diagnostics rules at `diagnostics.md:3-5`: ERR lines matter, WARN lines are informational, the answer is five sentences, and no log lines are pasted. The third is the allowed return reasons at `returns.md:18-19`.

For the return reasons the plan adds a suggestion: they would be better as an enum, a fixed list of allowed values, on the `create_return` tool.